**I'd love to watch the tokens roll in live while my Claude batch runs. How do I turn on streaming for it?**

There's no way to do that. The Message Batches API returns batch results as a single file, not as a stream, so streaming isn't supported. A batched request that includes this setting fails with a validation error:

```json
"stream": true
```

Remove it from each request before you submit the batch. To follow a batch, poll its status and retrieve the results once processing has ended for all requests. If seeing output as it is generated is essential, send that request to the Messages API directly instead of batching it.